# jq cookbook: extracting tool activity from a saved transcript page

These filters assume `page.json` holds one response from the Compliance API's local session messages endpoint, `GET /v1/compliance/apps/sessions/local/{session_id}/messages`, which Claude Enterprise organizations use to read sessions run on users' machines.

**List every tool call with decoded arguments**

```bash
jq '.data[] | select(.role == "assistant") | .content[]
    | select(.type == "tool_use" and .truncated == false)
    | {id, name, args: (.input | fromjson)}' page.json
```

`fromjson` is required because `input` is a string containing JSON. The remaining fields on a `tool_use` block are `id`, `name`, and `truncated`.

**List failed results**

```bash
jq '.data[] | select(.role == "user") | .content[]
    | select(.type == "tool_result" and .is_error)
    | {tool_use_id, name, text: [.content[].text]}' page.json
```

Results live in user-role messages. Each one has `tool_use_id`, `name`, `is_error`, `truncated`, and a `content` array whose entries are `text`.

**List incomplete blocks**

```bash
jq '.data[] | .id as $m | .content[] | select(.truncated) | {message: $m, type}' page.json
```

Expect hits wherever Claude searched the web. The result block is flagged because the search results are left out, and the cited answer is flagged because its citation metadata is removed, although the answer's wording and the query in `input` both remain.

**Limits of these filters**

- For the code execution tool, the first filter shows the code, while a placeholder stands where the non-text output was.
- For a connector call whose text was kept in a file, `input` has just a reference to that file. A saved result offers the file's path and a brief preview, and no filter can recover the rest from the call.